**Q: Plugins vanished from Cowork tasks on our managed machines. What setting does that?**

One Claude Code managed setting has exactly this effect: `disableSideloadFlags`. When it is set, Claude Desktop passes no plugins to Cowork tasks. The key may have been deployed with the terminal in mind, but Cowork (local mode) runs Claude Code on the member's computer, so Claude Code's managed settings affect Cowork as well.

Look for `disableSideloadFlags` in the `managed-settings.json` file on an affected computer or in the Claude Code policy your device management tool installs. Claude Code's managed settings, apart from `cleanupPeriodDays`, stop applying to Cowork if the Claude Desktop policy sets `requireCoworkFullVmSandbox` to `true`.